Agents and sessions keep running through the API even after the web console of a self-hosted Claude Managed Agents server is shut off. The console is on unless you disable it, and disabling it takes an edit to the settings file followed by a restart of your servers. The edit is this YAML, with the `console` section added when it's missing:

```yaml
console:
  serve: false
```